**Generator plus evaluator for an app that must answer instantly: good idea?**

No. Anthropic's "Building Effective AI Agents" guide says not to use the evaluator-optimizer pattern for real-time applications that require immediate responses. The pattern has one AI system generate content while another evaluates it and gives feedback, and the two repeat until quality standards are met. The guide rules it out in two other settings as well: simple routine tasks like basic classification, and resource-constrained environments with strict token budgets. That last exclusion fits the guide's observation that the pattern comes with higher token costs.